**Design note: Claude Code sessions that don't use an Anthropic account login**

The managed settings `forceLoginMethod` and `forceLoginOrgUUID` also decide whether a Claude Code session that doesn't rely on a login credential may start. Each kind of session is handled differently.

**Environment and helper credentials.** Sessions authenticating with `ANTHROPIC_API_KEY`, `ANTHROPIC_AUTH_TOKEN`, or `apiKeyHelper` are blocked at startup under either key, for separate reasons. Under `forceLoginOrgUUID`, Claude Code can't verify organization membership for such a credential. Under `forceLoginMethod`, the credential would take the place of the required sign-in.

**Cloud providers.** A team on Amazon Bedrock, Google Cloud's Agent Platform, or Microsoft Foundry is set up through that provider's own setup steps. The administrator then gives users the environment variables and instructions for generating cloud credentials, and users install Claude Code. These sessions authenticate against the provider, whose access policies govern them. The login keys block them only while one of the three credentials above, or an API key saved by an earlier Claude Console login, remains on the machine.

**Anthropic profiles and federation credentials.** The same rule applies: they start unless one of those leftover credentials is also present. Neither key checks which organization a profile belongs to.

**Claude apps gateway.** This self-hosted gateway signs developers in with the corporate identity provider and routes inference to a configured cloud provider. The value `forceLoginMethod: "gateway"` selects it rather than restricting it. Since no Anthropic organization is involved in that sign-in, `forceLoginOrgUUID` has no effect on it, and access control belongs in the gateway's identity provider. Keep both login keys out of the settings that the gateway serves.